**What `diagnostics` retains on `/v1/messages`**

The `diagnostics` option on `/v1/messages` turns on cache diagnostics, part of prompt caching in the Claude Messages API. Prompts and Claude's outputs are not stored, but a fingerprint made of cryptographic hashes and token-count estimates is retained briefly so it can be compared against the next request. Its zero data retention rating (Legacy ZDR and the beta Enterprise Frontier Safeguards ZDR) is "Yes (qualified)", meaning a bounded technical artifact is kept briefly for the feature to function. It is not HIPAA eligible.